With three sandbox environments, a Kubernetes redeploy of an old self-hosted Claude Managed Agents release calls for one server deployment and then three sandbox deployments, the latter only if the first succeeds. The server step, issued in the top directory of the old archive, is `helm upgrade cma-server kubernetes/server/chart --namespace cma-server -f cma-server-values.yaml --wait`. Servers that were stopped stay stopped after it if autoscaling is in use. Each sandbox step swaps in the environment's release name, namespace and values file, following the pattern `helm upgrade cma kubernetes/chart --namespace cma -f cma-values.yaml --wait`.